**What JSON body does the work item heartbeat request need? A raw curl against api.anthropic.com would help.**

It needs no body. Recording a heartbeat for a self-hosted environment work item on the Claude API is an empty POST, sent with `Content-Length: 0` and the Managed Agents beta header `managed-agents-2026-04-01`:

```bash
curl https://api.anthropic.com/v1/environments/$ENVIRONMENT_ID/work/$WORK_ID/heartbeat \
    -X POST \
    -H 'Content-Length: 0' \
    -H 'anthropic-version: 2026-10-21' \
    -H 'anthropic-beta: managed-agents-2026-04-01' \
    -H "Authorization: Bearer $ANTHROPIC_API_KEY"
```

The API key goes in the `Authorization` header as a bearer token. Optional inputs such as `desired_ttl_seconds` and `expected_last_heartbeat` are query parameters. The pre-built environment worker in the SDKs and CLI already makes this call, so running it by hand isn't required.